**Why the review arrived on turn 4**

Three turns passed before any code review appeared in the second session of the Claude Cookbook memory tutorial dated May 22, 2025. Claude Sonnet 4.6 spent them listing its notes directory (`view /memories`), reading a file (`view /memories/review.md`) and editing it (`str_replace /memories/review.md`). The fourth turn held the review of the async API client, and the fifth held the corrected version. Operations of Claude's memory tool therefore consumed three of the five turns on their own, out of the limit that the Python code passed to `run_conversation_loop` as `max_turns=5`.